**Where do I read the logs for a self-hosted Managed Agents server? Risk detection is acting up, and we have one Compose install and one Kubernetes install.**

Each deployment has its own command. Search the server log first, before you restart the server.

For the Docker Compose install, this command covers both `migrate` and `cma-server`:

```bash
docker compose logs migrate cma-server
```

For the Kubernetes install, select the server pods by label in the `cma-server` namespace:

```bash
kubectl -n cma-server logs -l anthropic.com/role=server --tail=-1 --prefix
```

Many risk detection problems leave a recognizable line in that output, such as `risk_detection.serve stays off`, `call failed`, or `waits for an open run`.